A language-learning app's admin reads "slackbot_version changed" in a home-built change log and opens a ticket asking who upgraded the bot. In fact, a colleague had switched Claude off in one channel.

The log prints raw values from the Claude Tag event `ccr_agent_updated`, which the Activity Feed records when a setting changes on a Slack channel or workspace. Its `updated_fields` uses the feed's own names rather than the setting names, so the log needs a translation step. In Python:

```python
SETTING_FOR = {
    "slackbot_version": "enabled",
    "default_model": "model",
    "default_environment_id": "environment_id",
    "guest_policy": "guest_policy",
}
```

With this lookup, `slackbot_version` reads as a change to `enabled`. Of these four, only `guest_policy` has the same name in both places. Instructions and reply mode have their own feed names, which a full map must add. The Claude Tag API is in beta and limited to Claude Enterprise organizations.